MCP tunnels are not available for Managed Agents on Claude Models on Google Cloud (Anthropic managed), even though Managed Agents itself works there. Self-hosted workers also differ on this platform: the developer writes them. The usual self-hosted sandbox steps for environment keys and for the pre-built workers do not apply, and the `ant` CLI's `ant beta:worker` command is not supported.